Anthropic's Design plugin, from the `anthropics/knowledge-work-plugins` repository, has two modes of use. Every command and skill works standalone, meaning without any integrations: the user describes a design, pastes screenshots or pastes transcripts. The same commands and skills are "supercharged", in the plugin's own term, when MCP connectors are attached. These connectors link the plugin to outside tools such as Figma, which lets a design critique pull designs directly instead of working from a description or screenshot.